A scientist with a specific question who wants a precise, scholarly answer backed by citations is served by the general-purpose agent in FutureHouse's lineup. That agent searches the literature, collects scientific sources, uses Claude to weigh the evidence in them, and then writes the cited response. FutureHouse named it Crow.